Base latency, the underlying processing delay of a model, matters less to the customer when a Claude support chatbot streams its replies. Because the text is displayed progressively, the impact of longer processing times is mitigated. In some cases this makes it possible to use more advanced models that have higher base latencies. The benefit holds for some deployments and is not guaranteed for every one.